**Three teammates, three different `ant` versions. What minimum should we standardize on for `ant apply`?**

*Our repo has agent files, one vault file, and a lead agent that names its subagent by file path.*

Standardize on CLI version 1.40.0 or later. `ant apply`, the command that creates and updates Claude API resources from files, has three version thresholds:

| What you use | Minimum CLI version |
|---|---|
| The `ant apply` command | 1.30.0 |
| Vault files in `vaults/` | 1.34.0 |
| A file path under `multiagent.subagents.predefined_agents` or `multiagent.workflows.predefined_agents` | 1.40.0 |

Your lead agent's subagent path sets the highest requirement, so it decides the minimum. If you removed that path and kept the vault file, 1.34.0 would be enough. With neither in the project, 1.30.0 is the threshold that remains.